To see how Anthropic's polling of a federation issuer's signing keys (JWKS) is going, look for three values in the Claude API's response: the number `consecutive_failures` and the timestamps `last_fetched_at` and `next_poll_at`. The sample response of Create Federation Issuer (beta, `POST /v1/organizations/federation_issuers`) groups them like this:

```json
{"consecutive_failures": 0, "last_fetched_at": "2019-12-27T18:11:19.117Z", "next_poll_at": "2019-12-27T18:11:19.117Z"}
```

Expect null instead for an issuer with inline keys, before polling begins, or while the status is temporarily unavailable. The object holding these values is named `poll_status`.